**Finding the error when a self-hosted runner stops over its base directory**

The terminal or your platform's container logs are where a Claude Code self-hosted runner's base directory errors appear. In self-hosted environments (public beta on Team and Enterprise plans), a runner on v2.1.225 or later checks `--base-dir` as it starts, and it can fail because the directory is unwritable or because the check times out. Either message goes to stderr, and it is missing from the log file because the runner hasn't yet opened the file named by `--log-file`.